One engineer runs claims screens at her desk and wants to see the results on screen. Her teammate runs the same screen in a CI job, where no browser exists, and worries that a failed attempt to open a window will break it.

The fraud-detection skill in Anthropic's anthropics/healthcare repository covers both. It tells Claude to show the dashboard, `index.html`, so the user can validate it visually. In Claude Code Desktop with the preview tool available, Claude serves the run directory with `npx serve "$FRAUD_OUT_DIR"` and opens it in the side-pane preview. Otherwise it tries OS openers in order and stops at the first that works: `open` (macOS), `xdg-open` (Linux), `wslview` (WSL), `powershell.exe start`, then `cmd.exe /c start`.

In headless or non-interactive runs (eval, CI, Cowork), Claude is to skip this and just report the path. A failure to open or serve must not fail the run.